A backend developer keeps a running tally of shell activity in Claude Code with two hooks, one before and one after each tool call, both using the matcher `Bash`. The numbers don't line up. Commands that Claude started with the Monitor tool appear only in the "before" log, and a WebSocket watch appears in neither.

Both gaps are expected. In Claude Code v2.1.314 or later, a `Bash` matcher extends to shell commands started with the Monitor tool on two events, `PreToolUse` and `PermissionRequest`. A `PostToolUse` hook with a `Bash` matcher doesn't run for Monitor, which explains the missing "after" entries. And a hook with a `Bash` matcher doesn't run for a WebSocket watch at all.

Changing the spelling won't help, since `^Bash$`, `Bash.*` and `Bash|PowerShell` are `Bash` matchers as well. His tally should not assume that these hooks see everything Monitor does.